`.appAttest`, `.proxied` and `.apiKey` are the three values that `ClaudeLanguageModel` accepts for `auth:` in Claude for Foundation Models, the beta Swift package for Apple's OS 27 betas. `.appAttest` lets you release an app with no back end. `.proxied` sends requests through a back end that you operate. `.apiKey` is for development only, because anyone can pull a key out of a shipped app and bill requests to your account.

```swift
ClaudeLanguageModel(name: .sonnet5, auth: .appAttest(clientID: "clid_..."))

ClaudeLanguageModel(
  name: .sonnet5,
  auth: .proxied(headers: ["X-App-Token": "..."]),
  baseURL: URL(string: "https://api.example.com/claude")!
)

ClaudeLanguageModel(name: .sonnet5, auth: .apiKey("YOUR_API_KEY"))
```